**From stakeholder requests to webhook types: a scheduled research agent on Managed Agents**

A product owner listed what she wants to be told about a research agent on Claude Managed Agents. A scheduled deployment starts it, and its coordinator delegates to subagents in child threads. Each request maps to webhook `data.type` values.

**"Tell me when the scheduled job begins."** `deployment_run.started` supplies `data.deployment_run_id`. The matching `deployment_run.succeeded` repeats that ID and means the run created its session. Fetching the deployment run yields the `session_id`, and the session events show the work from there.

**"Tell me if it could not start."** `deployment_run.failed` means no session was created, and the fetched run holds `error.type` and `error.message`. An automatic `deployment.paused` accompanies only non-recoverable errors (archived subagent, archived or missing environment). Rate limits and other recoverable failures do not pause the deployment.

**"Show each subagent as it starts."** `session.thread_created` fits only partly, because it also fires when the session's advisor is being consulted.

**"Show each subagent as it finishes."** `session.thread_terminated` fires when a child completes its work or a thread is archived. Like `session.thread_idled`, it covers child threads only, so the primary thread's end comes from `session.status_terminated`.

**"Report on grading."** `session.outcome_evaluation_ended` fires when the outcome grader finishes one iteration, so the notification is worded as a finished iteration.

**"Warn me if someone renames or removes a session."** `session.updated` covers changed properties such as name and configuration. `session.deleted` reports permanent deletion, and the notification is built without a fetch because no session object is left.